A cleanup function in a newspaper's archive-indexing agent keeps one reply per tool call and overwrites the older one. It was written before any tool took minutes.

That rule doesn't fit async tools on the Claude Messages API. When the final result is sent, the earlier running result, the block with `status: "running"`, stays in `messages`. The conversation then holds two `tool_result` blocks with the same `tool_use_id`. The first sits in the `user` message right after the call:

```json
{ "type": "tool_result", "tool_use_id": "toolu_01", "content": "Indexing started.", "status": "running" }
```

The second sits in a later `user` message and ends the call:

```json
{ "type": "tool_result", "tool_use_id": "toolu_01", "content": "Index complete." }
```

The API reads a call's state only from the conversation, and the first block is what made the call async. The developer should append the final result rather than replace the running one. This applies to custom tools on Claude Opus 4.8 and newer models.